`thread_already_continued` is an HTTP 400 error code for Threads in the Claude Messages API (`POST /v1/messages`). A request names the response it continues in `previous_message_id`, and the code means that the named response has already been continued. Each response can be continued only once. Continue from the `id` of the Thread's most recent response instead.